`toolPolicy` keys for managed MCP servers gained `*` wildcard matching in Claude Desktop v1.20186.0 (2026-07-09), for third-party (3P) deployments. Partial wildcard keys such as `"outlook_*"` that were already present in existing configurations took effect with this version. That included any `allow` wildcards, which pre-approve the tools they match. Exact keys and the standalone `"*"` key behave as before.